**Q: I assumed the Salesforce MCP Server in the Claude marketplace is only for looking up records. Is there anything in it for people who set up Salesforce?**

That assumption is too narrow. The Claude marketplace listing for Salesforce Headless 360, which is marked Beta, describes two groups of users. Knowledge workers ask about pipeline, summarize cases, create campaigns and draft updates. Builders are the second group, and the listing says they can use the Salesforce MCP Server to configure and customize Salesforce. In its words, the purpose is "to move their teams faster than ever," which is the listing's own claim. The listing also says the server honors Salesforce security, permissions and governance.